Mei-Ling, a data analyst, combined her search tool's two quality scores by simply averaging them. A configuration that scored 0.9 on one and 0.1 on the other came out at 0.5, which looked far too kind.

The Claude Cookbook's retrieval augmented generation (RAG) guide uses the F1 score for this job. Precision is the share of retrieved chunks that are relevant, and recall is the share of correct chunks that were retrieved. F1 is their harmonic mean, 2 × (Precision × Recall) / (Precision + Recall), and it tends toward the lower of the two values. It ranges from 0, the worst performance, to 1, perfect precision and recall. Mei-Ling's lopsided setup scores 0.18.

The guide's Python evaluation computes F1 from precision and recall averaged over all test questions:

```python
f1 = (
    2 * (avg_precision * avg_recall) / (avg_precision + avg_recall)
    if (avg_precision + avg_recall) > 0
    else 0
)
```